**An immediate answer, then late output: pairing results in Inference hooks**

With async tools, an application replies to a tool call at once and sends the real output later in the conversation, so a Claude Enterprise Inference hooks server can see several results for a single call. Grouping them in Python, given a parsed body `frame`:

```python
results = {}
for message in frame["messages"]:
    for block in message["content"]:
        if block["type"] == "tool_result":
            results.setdefault(block["tool_use_id"], []).append(block)
```

The key, `tool_use_id`, matches the `id` of the `tool_use` block that made the call.